**Checking how someone would be routed without changing anything**

A tenant administrator in Claude for Government may want to know which routing rule covers a particular person before touching any configuration. A routing rule places anyone who matches its condition in a given organization. Typing the person's email address into **Preview routing**, on the Identity and access page, answers the question with no side effects. When the address belongs to an existing account, read the result only as the matching rule. Whether that account gets moved or refused is not part of what the preview reports.